A journalist writing about how much code programmers still type by hand wants an on-record remark from someone who manages engineers. Anthropic's case study of Mintlify, a developer documentation platform, quotes Nick Khami, an engineering manager at Mintlify: "Everyone on our team is writing far more code using Claude than they are manually." Khami added that Mintlify's engineers found Claude the best for programming, and that everyone preferred it to all the other models they had tried. The statement is Khami's account of his own team's practice and preference, so the journalist should credit it to him by name and role. For background, the case study said the team used Claude Code for daily development, including implementing features, refactoring, debugging and writing tests.